A solo developer's meeting-notes app shows "Something went wrong" for every failed Claude API call. He wants different handling for a bad request, a bad key and a busy service, and he has been guessing at label names such as "auth_failed" in his Python comparisons.

The Claude SDKs return fixed strings through the error's `.type` field, which holds the API error type. Its values include these four:

- `"invalid_request_error"`: invalid request format or parameters (400)
- `"authentication_error"`: invalid or missing API key (401)
- `"rate_limit_error"`: too many requests, or a monthly spend cap (429)
- `"overloaded_error"`: the API is temporarily overloaded (529)

In the Python SDK, the comparison goes inside a handler for `APIStatusError`, which catches non-2xx responses:

```python
try:
    msg = client.messages.create(...)
except anthropic.APIStatusError as e:
    if e.type == "authentication_error":
        ...
```

These four aren't the complete set, so a fallback branch should handle other values.